**Q: I was browsing the anthropics/knowledge-work-plugins repo on GitHub and saw something about upgrading Zoom SDKs. What is that file, and where does it live?**

That is the SDK Upgrade Workflow (Changelog + RSS), a reference file in the partner-built Zoom plugin. Inside the plugin directory, `partner-built/zoom-plugin`, its path is `skills/general/references/sdk-upgrade-workflow.md`. The Zoom plugin itself is a Claude plugin for planning, building and debugging Zoom integrations.

The file describes a reusable process for taking a customer's Zoom SDK integration from an older version to the latest one with low regression risk. As its title suggests, the process works from Zoom's developer changelog and the RSS feed for the product and platform being upgraded.